**Two ways to stop a desktop call: `confirm` and `ToolError`**

Claude's computer toolset, in beta in the Python and TypeScript SDKs, sends each mouse or keyboard call to a driver, which is the class you write to operate a desktop. Your code can stop a call by two means, and they answer different questions.

| | `confirm` callable | `ToolError` |
| --- | --- | --- |
| Question | Is this action permitted? | Can or should the desktop run this input? |
| Where it lives | Passed to the driver's constructor | Raised (Python) or thrown (TypeScript) in the driver |
| Outcome | An error result, and the run continues | Your message, so Claude can send a corrected call |

`confirm` takes a `BetaComputerConfirmContext` and returns a boolean. The context's `member` is the tool's name and its `input` is the call's input. The screen isn't part of what it receives, so a purchase or a sent message shows up as an ordinary `left_click`, `type`, or `key`. Base the list of gated tools on the applications that Claude can reach on that desktop. After a refused `type` call, Claude reads `The user did not grant permission to run 'type'. Do not retry it unless the user asks you to.`

`ToolError` covers bad values. The SDK shouldn't be trusted to check input, and it puts no ceiling on `duration`, `repeat`, or `scroll_amount`. Reject a point outside the screenshot, a `wait` lasting several minutes, or a huge count outright, and don't adjust the value until it fits:

```python
from anthropic.tools import ToolError

def check_point(coordinate: list[int]) -> None:
    x, y = coordinate
    if not (0 <= x < 1280 and 0 <= y < 720):
        raise ToolError(f"[{x}, {y}] is outside the 1280x720 screenshot")
```

The 1280x720 size here is this example driver's screenshot size.